Sofia is writing an assistant for a bike courier service. She gave Claude a tool for looking up parcel status and expected the lookup to run by itself. The reply ended with no parcel status, and her function was never called.

This is how tool use with client-side execution works in the Claude API, as described in the Claude documentation used by the July 2, 2024 Claude Cookbook guide on retrieval augmented generation. When Claude determines that a tool is needed, it generates a tool use request, and the response has a `stop_reason` of `tool_use`. The next steps belong to Sofia's code:

1. Check whether `stop_reason` is `tool_use`.
2. Extract the tool name and input from Claude's request.
3. Execute the tool client-side, in her own application.
4. Send the results back to Claude in a `tool_result` content block.